**Q: I'm new to this. What is the "canary" in the code-modernization plugin's verification, and why would it break code on purpose?**

The canary is a deliberate break whose test failures are compared with those of the clean run. In the `modernize-verify` command of the code-modernization plugin for Claude Code, Claude copies the module, along with what it builds from, such as a parent POM, to a scratch folder outside `modernized/` and `analysis/`. There it breaks one line that matters: a rounding mode, a threshold by one, or a comparison. It runs the tests that cover that line, at least their class or file, and keeps the XML or raw log in `analysis/$system/equivalence/canary/<module>/`, where `$system` is the system name. A `Canary:` line in the notes is only a claim and is not counted.